# Design note: where resource handling lives in an MCP application

**Context.** The application sends prompts to Claude and draws its context from a Model Context Protocol (MCP) server. The server exposes resources, which are data items identified by URI. The application is written in Python.

**Decision.** Responsibilities are split into two layers. The MCP client handles communication with the MCP server. The application logic concentrates on using the returned resource data effectively. This separation of concerns keeps the code clean.

**The shared entry point.** The client offers one async function with this signature:

```python
async def read_resource(self, uri: str) -> Any:
```

Client code is used by other parts of the application, so the function is treated as a building block. One component calls it to fetch a document's contents, another to list the available resources, and another to integrate resource data into a prompt:

```python
names = await client.read_resource("docs://documents")
report = await client.read_resource("docs://documents/report.pdf")
```

Here `client` is the application's MCP client object.

**What stays inside the client.** Two details are kept away from callers. The first is the response shape: the server returns a `contents` list, and the client typically takes only `result.contents[0]`, the element holding the data and its metadata. The second is format handling. Content types vary between resources, so the client inspects `resource.mimeType`, the MIME type describing the format, and chooses the parsing strategy from it.

**What stays in the application.** Choosing which URI to request and placing the returned content in the prompt to Claude are both application decisions.